**Before asking a customer to troubleshoot their account**

Look at the app's own configuration before contacting a customer whose link attempt was refused in the linked billing beta of Claude Platform OAuth. If the app isn't live, is the person on the **Test users** list? Adding them or publishing the app resolves that. Does "only" follow your organization's name under **Who can link**? That setting blocks everyone until **Any Claude user** is selected on the **Settings** tab and **Save changes** is clicked. Both problems appear as `access_denied`.